A teammate asks the developer of a marathon timing system what exactly will be pulled and run on the shared test laptop when she tries connecting Claude to their private results tools.

The quickstart for MCP tunnels, a Claude Platform research preview for reaching a private MCP server, uses three images in its `docker-compose.yaml`:

```yaml
  mcp-proxy:
    image: us-docker.pkg.dev/anthropic-public-registry/images/mcp-proxy@sha256:d243d30642d39857a0579e465cb3b9bf3ae7c1141e83143bb6856777a31467a5
  cloudflared:
    image: cloudflare/cloudflared@sha256:0e56c13c7058fcef9c4f0e7d83372f82330548dbf8f8b366f3d8b506526d93b2
  hello-mcp:
    image: python:3.13-slim
```

The proxy and cloudflared images are pinned by sha256 digest, while the sample server runs on the `python:3.13-slim` tag. She can also report that every volume is mounted read-only with `:ro`: the proxy config, the `data` folder and `hello_server.py`. All three services carry `restart: unless-stopped`.